# Billing FAQ: why input tokens changed after moving to `computer_toolset_20260801`

**Our requests grew after we left `computer_20251124`. Is that expected?**
Yes. The two generations of Claude's computer use tool carry different fixed overheads. The earlier beta versions, `computer_20251124` and `computer_20250124`, add 466–499 system prompt tokens plus about 735 input tokens per tool definition (measured with `computer_20250124`). With one definition, that sums to roughly 1,201–1,234 tokens, and none of it describes the toolset. Declaring `computer_toolset_20260801` with its default members adds about 4,500 input tokens.

**Does the toolset figure vary by model?**
It is about 4,590 tokens on Claude Sonnet 5 and about 4,520 on the other supported models. The amount covers the member tool definitions and the tool use system prompt.

**Can we trim it?**
Turning off the `zoom` member through `configs` removes about 410 tokens, which leaves about 4,180 on Claude Sonnet 5:

```json
{
  "type": "computer_toolset_20260801",
  "configs": {
    "zoom": { "enabled": false }
  }
}
```

Zoom lets the model inspect a region at full resolution, so weigh the saving against that ability.

**These numbers are approximate. Where is the exact one?**
The `usage` field of the response reports the exact count for that request. To estimate before sending, use the token counting endpoint.

**What else is billed?**
Standard tool use pricing applies. Each screenshot or zoom image you return in a tool result is billed as image input, and tool execution results returned to Claude consume tokens too. If bash or text editor tools run alongside computer use, their token costs come on top.